Grace has just edited an API file and wants feedback on it, but she does not want to look up which helper to call. The usage illustration in the standard plugin example (plugin-structure skill, Anthropic's plugin-dev plugin) shows a plain-language request being enough for the `code-quality` plugin:

```
> Review the changes in src/api/users.js

[code-reviewer agent selected automatically]
```

The code-reviewer agent, defined in `agents/code-reviewer.md`, is selected without being named. Its sample review lists critical issues and suggestions by line number, each with an explanation and a priority. Line 45 has an SQL injection vulnerability caused by string concatenation, marked CRITICAL, with advice to use a parameterized query. Line 67 lacks error handling around a database query and is marked HIGH. A suggestion at line 23 to cache user data with a Redis layer is marked MEDIUM.